**`usage.output_tokens` on requests with server tools**

`usage.output_tokens` reports the output tokens of a Claude API request, and it isn't always bounded by `max_tokens`. The exception is a request that uses server tools. Such a request can call the model more than once, and the reported number can then be higher than the `max_tokens` value that was sent.